**I assumed `agent` in a Claude API deployment run would just be an ID string. Is it?**

No, it is an object. In the example deployment run returned by the beta Run Deployment Now endpoint (`POST /v1/deployments/{deployment_id}/run`), `agent` has three members:

```json
"agent": {
  "id": "agent_011CZkYqphY8vELVzwCUpqiQ",
  "type": "agent",
  "version": 1
}
```

The agent's identifier lives one level down, in `id`. Beside it, `type` is set to `"agent"`, and `version` is a number (1 in this example) rather than a quoted string. A deployment run is the `BetaManagedAgentsDeploymentRun` object that records one execution of a deployment.